**Parallel `Task` calls in the Claude Agent SDK (Python)**

`Task` is the tool through which the model spawns sub-agents (isolated workers) in the Claude Agent SDK for Python. When the model emits multiple `Task` calls in a single turn, the SDK runs them in parallel. Parallelism is therefore prompt-driven, not code-driven, and the system prompt needs to tell the orchestrating agent to work this way:

```
When researching multiple topics, spawn a separate researcher for each in the same turn — don't wait for one to finish before starting the next.
```